Mei writes the internal FAQ for a publishing house that uses Claude Enterprise. One entry lists the regions that requests travel to and the country where data is kept, and ends with "no other locations are involved." An editor asks whether that last claim holds when something breaks and Anthropic has to investigate.

The claim should be removed. For commercial products such as Claude Enterprise and the Anthropic API, Anthropic may also process data for internal processes in countries where Anthropic or its affiliates operate. Its examples of such processes are safety-related review, product support and incident response. This comes in addition to default traffic routing, which may go to select countries in the US, Europe, Asia and Australia unless otherwise agreed or instructed, and to storage, which is in the US. Mei adds internal processing as a third item.